You can keep Claude's access to an outside service even after you drop the plugin that brought it. A plugin in Claude Science can come with connectors, which give Claude that access, and they don't all have to leave with it. At the time you remove the plugin, you pick the connectors to remove too, and Claude can go on using the rest.